For an agent to follow a house procedure every time, whether a brand voice, a triage checklist or a report template, it gets a custom skill. A small one is written on the spot, and a larger one is outlined in NEXT-DIRECTIONS, where upcoming increments are planned. For an agent to set something off in the founder's backend or product, it gets a custom tool with an `input_schema`. Execution happens on the founder's side, and their app sends back `user.custom_tool_result`. Both Claude Managed Agents mappings appear in the interview guide of Anthropic's launch-your-agent skill.